**In our deployment agent, Claude sometimes requests "build" and "deploy" in the same turn even though the second needs the first. Is there a prompt-level fix?**

Add one sentence to the system prompt of your Claude Messages API request:

```text
Only batch tool calls that are independent of each other.
```

A batch here means several `tool_use` blocks returned in a single assistant turn. The instruction reduces how often dependent calls appear together in one batch. It is not a guarantee, so your code should still handle the case. You can run the batch sequentially, stop on the first failure, and return `is_error: true` for each call you didn't run. Alternatively, you can run it in parallel and return `is_error: true` with the natural error message when a prerequisite hadn't completed, after which Claude will reissue the call.